Diego noticed that the address framing his web editor inside Claude changes each time he starts a new conversation, so the hostname he copied into his server's allowlist keeps going stale.

That address is the sandbox host. The views of a connector's MCP App, each one a rendered instance of the app's UI, load from the connector's own sandbox host, a subdomain of `claudemcpcontent.com`. When `ui.domain` isn't set, every conversation gets a different host, which is what Diego sees.

He should set `ui.domain` on the view's `ui://` resource on his MCP server. With it set, conversations can share one host, though he shouldn't depend on that in every conversation. His site's `frame-ancestors` directive then lists that exact host along with `https://claude.ai`. A wildcard such as `https://*.claudemcpcontent.com` would let other connectors' MCP Apps frame his site.